**Q: Our shop has a dead summer and a crazy December, much like the sample boutique in Anthropic's Small Business plugin. How does the content-strategy example time its seasonal content?**

It plans content ahead of each season. Under "Seasonal opportunity", the content-strategy skill's retail boutique example handles the sample shop's July–August slowdown by planning clearance content for May and June, with a "Summer refresh" angle for lighter pieces. It also suggests considering a flash sale in early July to drive traffic during the slow season. For the November–December peak, it positions leather jackets as holiday gifts (luxury, timeless) and features gift guides in October. The months come from the sample owner's own description of the vintage clothing boutique's peak and slow seasons.